The pauses between repeated attempts look uneven in the traces of a board-game rules helper, and its Go developer has started writing code to read response headers and sleep for the right amount of time.

That work duplicates what the Anthropic Go SDK does. For most methods, `client.Messages.New()` included, two Claude API response headers control retries. The header `x-should-retry`, holding `true` or `false`, settles whether another attempt happens, and the SDK obeys it over the HTTP status code. The header `retry-after` says how long to wait before the next attempt. Without it, the SDK falls back on a short exponential backoff, meaning waits that grow from one attempt to the next.

Certain create methods, such as `client.Beta.Agents.New()`, are stricter. They retry only on a 429 or a failure to connect, and `x-should-retry: true` does not make them retry any other error.